"Lessons from Anthropic on building effective human-agent teams" describes how work with AI is moving from single-player to multiplayer. Its examples come from Anthropic's own teams. Claude Academy lists it in the collection on human-agent teams, among the insights from companies that are building teams in which people and AI agents work together, next to a conversation about Slack's approach.